Two kinds of secret on Claude Platform on AWS are write-only: the signing secret of a webhook and the secret fields of a vault credential. Write-only means the read routes do not hand them back. A principal that calls `GET /v1/webhooks/{id}` receives metadata only, and a principal that reads a vault credential gets no secret fields. The AWS IAM actions behind those reads are `aws-external-anthropic:GetWebhook` and `aws-external-anthropic:GetVault`, and granting either one does not expose the secret values.